Chart 9 and Chart 10 are the charts assigned to pages 8-10, Valuation & Estimates, of the earnings update report in the earnings-analysis skill, which belongs to the earnings-reviewer agent plugin in Anthropic's financial-services repository. Chart 9 shows P/E or EV/EBITDA bands. Chart 10 is a price target walk from the old target to the new one. The template asks for 1-2 charts to be embedded on these pages.